Lena, a data analyst, kicks off a cleanup of her reporting scripts before leaving the office and picks the conversation up the next morning. She is curious where her code went overnight and why the history was still there.

She used an Anthropic-hosted Claude Code cloud session. Her repository was cloned into an isolated virtual machine (VM) belonging to that session. Anthropic stores the session transcript, which is what lets her come back to it later.

No separate rulebook applies to cloud work. The code and session data fall under the retention and usage policies for her account type. Her prompts, the code changes, and the outputs are handled under the same data policies as when she runs Claude Code locally. To know how long the data is retained, Lena looks at what her account type provides.